**The 5-second response rule for organization webhooks**

Organization webhooks, in beta on the Claude API, deliver events about your organization from Anthropic to an HTTPS endpoint that you register. The receiver has 5 seconds to answer each delivery, and any status in the `2xx` range is accepted. Anthropic records a failed attempt when a different status comes back or when nothing comes back. Slow work belongs after the response: acknowledge the event first, then process it.